**Q: Am I right that Anthropic's Opus 5.5 retail demo went past the analysis and produced something shareable?**

That's correct. In the demo, Claude Opus 5.5 analyzed why revenue growth had slowed at a hypothetical retail company, then turned the analysis into a document holding charts and interactive elements alongside text. One of those elements was a slider showing how sales change with the distance between a new store and an existing one. A teammate reviewed the doc at the same time. Afterward, the manager asked Claude to turn the doc into board slides that opened with the answer. Anthropic described the project in an article dated November 12, 2026.